Dust, a platform for building enterprise AI agents, saw Claude's advantage most clearly in autonomous research. It reported that the number of sources Claude consulted for a single research task grew from five to fourteen as Claude's agentic capabilities improved; the case study Anthropic published does not identify the versions involved. CTO Stanislas Polu said: "The new Claude models didn't just answer the question; it proactively explored adjacent information and synthesized across sources."